A skill-versus-agent visualization is a step that Claude Academy's AI Fluency for Scientists (beta) places before turning a skill into an agent. A skill is saved work you trigger, and an agent is an AI that works toward a goal on its own. In the chat where the skill was made, ask Claude: "Make me a visualization that compares the anatomy of this skill with the anatomy of an agent that has the same objective, so I can see what additional pieces would turn this into an agent." Notice which pieces the agent has that your skill does not.